"These look fine, send them out," types a buyer who is late for a meeting after reading her quote-request drafts. Under the supplier-quote-request skill in Claude for Manufacturing, that message gets her the drafts and a sentence saying nothing was sent. The buyer sends every supplier email herself. Her yes covers only the drafts shown, to the suppliers shown, and does not stretch to other drafts or other recipients.

Because the sending happens outside the skill, the skill records a send only when the buyer says she sent it, and it uses the date she gives. The first send recorded this way becomes `rfq_issued_at`, the point at which the request for quote went out. If she never reports sending, no send is recorded.